Two agents seemed necessary to the developer of a translation-review tool for a mobile app. One would use Claude Platform's agent toolset, and the other would reach the GitHub repository holding the string files. He had started sketching Go code to pass notes between them.

One agent can hold both. In Claude Managed Agents, called through `client.Beta` in the Go SDK, the `Tools` slice of `anthropic.BetaAgentNewParams` accepts the agent toolset, which includes tools such as web fetch and web search, and an MCP toolset, which exposes a declared MCP server's tools, as separate entries:

```go
Tools: []anthropic.BetaAgentNewParamsToolUnion{
    {OfAgentToolset20260401: &anthropic.BetaManagedAgentsAgentToolset20260401Params{
        DefaultConfig: anthropic.BetaManagedAgentsAgentToolsetDefaultConfigParams{
            PermissionPolicy: anthropic.BetaManagedAgentsAgentToolsetDefaultConfigParamsPermissionPolicyUnion{
                OfAuto: &anthropic.BetaManagedAgentsAutoPolicyParam{},
            },
        },
    }},
    {OfMCPToolset: &anthropic.BetaManagedAgentsMCPToolsetParams{MCPServerName: "github"}},
},
```

The value `"github"` refers to the `Name` of a server that the same agent declares in `MCPServers`.